At a regional library consortium, staff logins are handled on one host and the catalogue tools run on another. Helen, the consortium's systems developer, is exposing the catalogue to Claude through a remote MCP server and assumes she must first move the login service onto the same host.

The move isn't necessary. Claude locates the authorization server, the service where users sign in over OAuth, by reading the MCP server's protected resource metadata, a JSON document defined in RFC 9728. The authorization server named in that document can be on a different host from the MCP server. Helen lists her login service's issuer URL in the document's `authorization_servers` field and has the MCP server answer unauthenticated requests with a `401` whose `WWW-Authenticate` header points at the document. The login host must also serve its own discovery metadata and be reachable from Anthropic's published egress range.